**Our finance team tracks cloud costs in CloudZero. Do we have to check Claude Enterprise spend separately in Anthropic's console?**

No. The Claude Enterprise Analytics API makes usage and cost data available programmatically, so finance and IT teams can bring it into tools they already run. In its July 2, 2026 announcement, Anthropic named CloudZero and Datadog Cloud Cost Management as examples of such tools. Once the data is pulled in, Claude spend appears alongside the rest of the organization's cloud and AI spend. Results from the API can be filtered four ways: by date range, team, product or model. The same usage metrics remain available in the admin dashboard for anyone who prefers to look there.